**Params that `compaction` can't be combined with (Claude API, Anthropic TypeScript SDK)**

The `compaction` param of the `compact-2026-09-04` beta yields only a summary block, never a reply. The API therefore rejects it alongside `context_management` and alongside params whose sole purpose is shaping a reply: `stop_sequences`, a `tool_choice` of `any` or `tool` (which forces a tool), and `output_config.format` or its deprecated form `output_format`. That includes `output_config.format` on any entry in `fallbacks`. The TypeScript SDK's beta tool runner omits these from its compaction request and restores them on later requests.